A computer science student interning at a dental-supply distributor has never written a chat bot. His manager wants a small Zoom bot by the end of the month, and he is unsure which of Zoom's example projects to open first.

The Team Chat samples reference in the Zoom plugin for Claude, part of Anthropic's `knowledge-work-plugins` repository, answers directly. It marks `chatbot-nodejs-quickstart` with "Start here". Of the 10 official Zoom Team Chat samples that the reference analyzes, this is the only one rated Beginner; the other nine are Intermediate or Advanced. The reference recommends it for first-time chatbot developers and describes it as a tutorial series that runs from setup to advanced features. The intern can find the Node.js project at https://github.com/zoom/chatbot-nodejs-quickstart.